**Entry bundle: the only place a version shows**

An entry bundle holds the raw bytes of consecutive leaves (event entries) in the Access Transparency transparency log, which is in beta on the Claude Compliance API. A leaf's schema version appears in those bytes and nowhere else. The Activity Feed does not report it, and the proof endpoints do not either. Checking a served event does not depend on that information: the verifier constructs one entry per eligible version, hashes each, and accepts the event when any of the hashes matches.